# Glossary of retention terms for Claude Managed Agents

**Transcript.** The history of a session. Who stores it depends on who runs the service. When Anthropic runs Claude Managed Agents, Anthropic keeps transcripts until you delete them.

**Self-hosted Claude Managed Agents.** The deployment in which you run the server, its database, and the sandboxes. Transcripts are yours to store, although model calls still carry the conversation to your inference provider, the service that answers them.

**Self-hosted sandboxes.** A narrower arrangement, in which you host the sandboxes and nothing else. Because Anthropic runs the rest, it stores the transcripts until you delete them.

**Legacy zero data retention (Legacy ZDR).** An arrangement that some organizations have with Anthropic. It covers a self-hosted server's calls to the Claude API in the same way as other Messages API calls, though some models carry their own data retention requirement wherever they're offered. It does not cover transcripts that Anthropic stores, and that includes transcripts from self-hosted sandboxes.

**Model gateway.** An intermediary that a self-hosted server can call, which sends the calls on to a provider. The terms that apply are those of that provider.

**Model reply record.** An entry that a self-hosted server keeps for each model reply, by default for 45 days, so that an administrator can find the session and people behind it. It holds no conversation content.

**`store.model_request_retention_days`.** The self-hosted server setting that, at `0`, stops model reply records and permanently deletes them from your database, usually within 2 hours of the last restart. Copies in backups survive, and the server loses its way of finding the session behind a reply. An earlier release fails to start with this setting, so upgrade every server to the latest release, then set the value, then restart the servers.